Before a release, a developer of a hotel concierge bot replays twenty saved chats to see whether the bot damages Claude's earlier reasoning. Every chat passes, and he is ready to sign off.

The bot uses Claude Fable 5.1, a model with preserved thinking: the Claude API checks each replayed `thinking` block against the conversation that produced it. The check needs a block to examine. A test slice, meaning the captured conversations being replayed, that never sends a thinking block back scores perfectly and proves nothing.

The replay script `drop_block_probe.py` warns when a conversation's maximum replayed-thinking count is zero. He should read that number first on every run, and suspect the slice before drawing conclusions about the bot's code. A zero drop count is meaningful only when most turns replay thinking.